**Q: I have saved searches from the Claude OpenTelemetry beta that group `anthropic.compaction` spans by model. What do I change when migrating?**

Point them at the spans one level down. To get a compaction's model or its token usage, query the `anthropic.model_request` spans that are nested under each `anthropic.compaction` span, rather than the compaction span itself.

In practice, the compaction span tells you which model requests to look at, and the model request spans under it supply the values. If a search should cover compaction only, restrict it to the `anthropic.model_request` spans beneath an `anthropic.compaction` span, because the Claude API can emit a span for each model request. Filtering on `service.name` = `claude-platform` finds Claude API spans in your observability platform.